**"Third-party notices" in the claude-code-playground entry template**

"Third-party notices" is a section of the entry README template in anthropics/claude-code-playground, the Anthropic DevRel team's repository of Claude Code setups, skills and demos. It holds one line for each third-party product, service or mark named in the entry, in this form:

```
[Product] is a trademark of [Owner]; use here is descriptive and implies no endorsement.
```

Where there are none, the author deletes the body and writes "None".